`otlpProtocol: grpc` became a supported way to export Cowork task telemetry in Claude Desktop v1.20186.0 (2026-07-09), for third-party (3P) deployments. The support came with two conditions: it covered macOS and Linux, and it applied when no network proxy is configured.